# Decision guide: block listed targets or pass listed targets in a request hook?

A request hook for Claude Code's self-hosted Agent Proxy is an executable named `request` that can block or answer a request before Anthropic checks it. A hook can name what it blocks and pass the rest, or name what it passes and block the rest. What the hook receives decides which style fits.

**Is the rule about a name or about a server?** The hook gets the host name or IPv4 address that the client sent. A rule on one host name covers only that name. If that is all you need, a rule on the name is enough. If the block must cover the server, pass only the hosts you list and block everything else.

**Can you reproduce how the server treats a path or query?** The hook sees both still percent-encoded. The server can decode the target, drop dot segments, repeated slashes, or `;` parameters, or ignore letter case before it routes the request. If you can match the form that the server routes on, do so, and block a path that remains encoded after one decode. Otherwise, pass only the targets you list and block the rest.

**What should the refusal say?** In both styles, the hook's block or answer comes before any session is checked. Include only what you would give any client that can reach the proxy. Whenever a response includes text taken from the request, such as the refused path, escape it.